**Q: I remember `/model` being session-only in Claude Code, with `d` in the picker to save a default. Did I make that up?**

You remember it correctly, but for a narrow range of versions. In Claude Code v2.1.144 through v2.1.152, `/model` applied only to the current session, and pressing `d` in the picker saved a default.

The current behavior in interactive sessions is the reverse. Pressing `Enter` in the picker, or typing `/model <name>`, switches the model and saves it as the default for new sessions in your user settings. To change the model for one session and leave the default alone, open the picker with `/model` and press `s` on the row.